Guests of a boutique hotel group complain about the help window on its booking site. It offers a fixed menu of buttons, and it forgets what a guest said two messages earlier. The developer who maintains it wants something that holds a real conversation about late arrivals and room changes.

The matching use case on Claude Platform is the customer support agent, a chatbot built with Claude to talk with customers. Claude can power chatbots that are intelligent and context-aware, and context is what the button menu lacks. The aim is to enhance customer support interactions. Anthropic's customer support agent guide, an in-depth production guide, is devoted to building this kind of chatbot. It is separate from the ticket routing guide, which deals with classifying and routing tickets. Because the hotel wants a conversation with guests, the developer should work from the customer support agent guide.